For a museum's audio-guide writer, an engineer began coding two custom functions, one to look up the house style rules and one to save notes about exhibits. She wanted the rules protected from edits.

Neither function is needed with memory stores in Claude Managed Agents. On a self-hosted environment, `EnvironmentWorker` (the Python, TypeScript or Go SDK worker that executes tools on your machines) adds each store's directory to the file tools' `allowed_roots`. The agent then handles memories with the ordinary `read`, `write`, `edit`, `glob` and `grep` tools. A store attached with `access: "read_only"` also goes into `read_only_roots`, which suits the style rules. In Python, at session create:

```python
resources=[{"type": "memory_store", "memory_store_id": style_store_id, "access": "read_only"}]
```

A session takes up to 8 stores. Self-hosted stores are not available on Claude Platform on AWS or Claude Models on Google Cloud (Anthropic managed).